# Pull request description: add team and glossary memory to the translation agent

**Summary.** The translation agent on Claude Managed Agents now receives two memory stores (beta), which are document collections that persist across sessions.

```python
session = client.beta.sessions.create(
    agent=agent.id,
    environment_id=environment.id,
    resources=[
        {
            "type": "memory_store",
            "memory_store_id": glossary_store.id,
            "access": "read_only",
            "instructions": "Approved terms. Consult before translating.",
        },
        {
            "type": "memory_store",
            "memory_store_id": team_store.id,
            "access": "read_write",
            "instructions": "Record this team's tone preferences.",
        },
    ],
)
```

**What changed in the Python call.** Both entries give the type `memory_store` and the store's `memstore_...` ID, then set the two optional fields, `access` and `instructions`.

**Why `team_store` is a variable.** All teams share one agent configuration, and each team has its own store. A separate store can also be archived on its own schedule without touching the glossary.

**Why the glossary is `read_only`.** The agent looks terms up and has no need to edit them. The default would have been `read_write`. Enforcement happens in the filesystem, so a write to the glossary mount is rejected.

**No system prompt edits.** The platform adds a short note for each mount, listing display name, mount path, access mode, the store's `description` and any `instructions`. Our `instructions` strings apply to this session and are far below the 4,096-character cap.

**Known limits.** We use 2 of the 8 stores allowed per session. Sessions that are already running won't pick up this change, since memory stores, unlike file resources, can be attached only at creation and can't be removed later.

**Out of scope.** Amazon Bedrock, where the agent reaches stores through service-run memory tools instead of a mount.